# Design note: joining Compliance API activities on tagged IDs

A service that stores activities from `GET /v1/compliance/activities` can link related records through tagged IDs, the prefixed identifiers that the activities carry. This note covers three record families and what each join can show.

**Claude Security API tokens, joined on `token_id` (`sctk_...`).** A row opens with `claude_security_access_token_created`, recorded when a user creates a personal access token. The table keeps the ID and the optional `expires_at` date-time. It needs no column for the token itself, which is never recorded. A matching `claude_security_access_token_revoked` marks a user's revocation of one of their own tokens. The table should label an unmatched row "no revocation recorded" and not "active", because some revocations go unrecorded, such as those made outside Claude Security.

**Claude Security findings, joined on `finding_id` (`find_...`).** Each `claude_security_finding_updated` activity gives a state change in `action`, which is "reopened", "resolved" or "unspecified", and names the finding's scan project in `scan_project_id` (`spj_...`). The schema must not assume a human actor. A user can resolve or reopen a finding, and so can an automated Claude Security process, shown as a system actor with the process named in its service field.

**Claude project tags, joined on `claude_project_id`.** A `claude_project_tags_updated` activity means that the tags on that project changed. It lists tag keys, the label categories such as a cost code, in two optional arrays. `set_claude_project_tag_key_ids` covers keys that received a new or changed value, and `removed_claude_project_tag_key_ids` covers keys whose value was taken off the project. Python ingestion code should tolerate either array being missing:

```python
changed = activity.get("set_claude_project_tag_key_ids", [])
removed = activity.get("removed_claude_project_tag_key_ids", [])
```